**I assumed clinical-note-extract files any finding that isn't the patient's under family history. Is that right, even for something like an organ donor's infection?**

No, the skill separates relatives from other non-patients. In clinical-note-extract, from Anthropic's anthropics/healthcare repository, the `experiencer` axis records whom a finding is asserted of, and it has three values: `patient`, `family_member` and `other`. The default is `patient`. A finding asserted of a relative, as in "Mother with breast cancer.", is `family_member`. A finding asserted of a donor, a fetus or another non-patient is `other`. An infection noted in a donor would therefore be coded `other`, not `family_member`.